**Filtering score files before analysis**

Transcripts are not the only material that must be cut down to the train split when tuning a Claude-powered app on an eval; score tables get the same treatment. The analyzer subagent needs per-case values for all metrics and each case's movement through earlier rounds, limited to train cases and paired with last round's train traces. The per-metric values are in `results.jsonl`, and the round-by-round movement is in `trajectory/scores.tsv`.